**Q: What's the most basic way to use Claude Cowork?**

In Anthropic's five-level maturity model for Claude Cowork adoption, the entry point is Level 0: using Cowork as a chat Q&A. You connect Slack or Drive, ask a question and get an answer back. The example prompt in Anthropic's guide "Deploying Claude across your organization" is "Summarize what was decided in #project-atlas this week," which asks for a recap of the week's decisions in one Slack channel. Creating something new, such as a deck or a spreadsheet, belongs to the next rung, Level 1.